# Worked Example: A COPPA Question and a Stale Watch File

Suppose that in November 2026 a skill in the privacy-legal plugin, part of Anthropic's claude-for-legal repository, consults the plugin's Privacy Currency Watch about COPPA, the children's online privacy rule at 16 CFR Part 312. Assume that nobody has updated the file since it was last verified on 2026-05-10.

**Step 1: check the date.** The file instructs a skill to look at the last-verified date first. Six months exceeds the 90-day limit, so the file is stale.

**Step 2: say so.** With the prescribed wording filled in, the skill states: "The currency watch was last verified 2026-05-10 — 6 months ago. I'm using it as a checklist of areas to search, not as a source of current status."

**Step 3: read the entry as a checklist.** The COPPA entry concerns the 2025 Amendments, which carried a compliance deadline of April 22, 2026. It yields four items to search:

- the inclusion of biometric identifiers and government IDs in "personal information";
- the requirement of separate verifiable parental consent for third-party disclosure tied to targeted advertising;
- the mandatory written information security program;
- the prohibition on indefinite retention.

**Step 4: verify.** The entry points to the FTC's COPPA page at https://www.ftc.gov/legal-library/browse/rules/childrens-online-privacy-protection-rule-coppa for current status.

The entry explains why COPPA is on the list at all: "A plugin that knows pre-2025 COPPA looks competent while being stale." That pointer to the FTC page is part of the entry itself, so it applies even when the file is within its 90 days.